**Isolating an agent without Docker**

A single developer or a CI/CD pipeline running Claude Code or an Agent SDK application may want isolation without building container images, writing Docker configuration, or setting up networking. OS-level enforcement of file and network limits, with the proxy already included, meets that need and improves security significantly in many such cases with minimal setup. The tool that provides it is sandbox-runtime, hosted at github.com/anthropics/sandbox-runtime. If a deployment calls for stronger isolation than this lightweight approach offers, a container or a VM is the better match.